**What can I actually send to MagicSchool through the Claude connector, and can I change it afterward?**

The MagicSchool Connector (MagicSchool AI on the Claude marketplace) imports classroom-ready materials. Its listing gives lesson plans, activities, planning notes and reusable instructional resources as examples of what educators can bring in. The materials land in your MagicSchool Resource Library, and you can access and edit them later in MagicSchool, so a lesson plan you save today can be opened and revised there before you teach it. All of this depends on one condition: your organization must have enabled the connector.